Five consecutive model calls with small context are preferable to a single call with a huge context, in the opinion of Rocket Money's Chase Adams. He pointed to recency and primacy effects and said Claude tends to get the most right when given the least context. Adams made the remark while describing a system using Haiku 4.5, Sonnet 5 and Opus, in which each part has just one responsibility. That system is Rowan, Rocket Money's text-message financial assistant.